When a domestic worker raises a sensitive immigration question, or one whose answer would amount to the unauthorized practice of law, the intended response is a referral to people: an attorney, a local affiliate, or a fully staffed worker experience team. How a tool acts in high-stakes moments like these is the most difficult thing to evaluate, according to Anthropic's case study. The National Domestic Workers Alliance built these guardrails into Ask Aya, its support tool running on Claude.